A developer rotates off a project and should lose access to its Claude Platform workspace but stay in the organization. On the Claude Console Members page, the clicks are **More actions** (three dots, at the end of their row), **Remove member**, and **Remove**. This won't work on anyone who currently holds the organization admin or billing role. It also goes too far when the page is set to **All**, which drops the person from the organization. So the first move is to pick the project's workspace in the **Workspace** dropdown.